**I called `set_mode(False)` and `messages` didn't change. Bug?**

That is intended. In the Python orchestration-mode example for the Claude API, `ModeAgent` toggles default subagent fan-out with mid-conversation system messages (on supporting models and platforms), and `set_mode()` only updates flags. The notice travels with the following user turn.

```python
def set_mode(self, mode_on: bool) -> None:
    if mode_on == self.mode_on:
        return
    if not mode_on:
        if self._mode_announced:
            self._exit_pending = True
    else:
        self._exit_pending = False
    self.mode_on = mode_on
```

Two edge cases follow. If the model was never told the mode was on, no exit notice is queued at all. If you switch off and back on before the next user turn, the pending exit notice is cancelled and never sent.